**A log filter that misses newer runner tokens**

Chen operates a Claude Code self-hosted runner behind a corporate proxy. Long ago he wrote a proxy rule and a log scrubber, a filter that hides secrets in logs, and both look for `oat01-`. Reviewing output one morning, he spots a token that the scrubber left visible.

The pattern is too narrow. Claude Code 2.1.332 (November 25, 2026) changed the self-hosted runner's `CLAUDE_CODE_OAUTH_TOKEN` so that its prefix can end in `oat02-` as well as `oat01-`. Both forms are possible, so replacing one string with the other would still leave a gap.

Chen needs to update every proxy rule and log scrubber that matches `oat01-` so that it also handles `oat02-`. The scrubber should mask the whole value of the token, not just part of it.